A test engineer often runs quick shell commands from the Claude Code prompt by starting the line with `!`. After an update, Claude began commenting on the output each time, and he wants the old quiet behavior back.

The change came in Claude Code 2.1.186. Since then, `!` bash commands trigger Claude to respond to their output automatically. Previously the behavior was context-only: the output went into the context without prompting a response.

To keep the previous behavior, he sets this in settings.json:

```json
"respondToBashCommands": false
```

Bash mode, the name for `!` input, gained another feature in Claude Code 2.1.193: live file path autocomplete, which helps him when he types the path to a test file.